**Keeping cloud session transcripts after deletion**

*What's the default retention for sessions that run in the cloud, and can I pull them back from the Compliance API after someone deletes them?*

Remote session transcripts (cloud sessions) other than Claude Tag have no default retention period. Your users control their retention by default. For sessions that Claude starts from a chat, your organization's retention policy applies as well.

Deleted content can't be recovered through the Claude Compliance API. If you must hold on to chat content or remote session transcripts after they are deleted, for example under a legal hold, export chat, file, artifact, and remote session content to your own archive at the time you ingest it.